Ten location pages that repeat the same paragraph and change only the town name would fail a duplicate-content check. A site would also fall short if HTTPS covered only part of it or left mixed content, if the layout could not be read and tapped at phone width, or if the main content took longer than a couple of seconds to appear on a normal connection. Broken links in the main navigation or on "money pages" fail too. These tests are among the technical checks in the seo-ai-visibility audit checklist of Anthropic's Small Business plugin.